HIPAA readiness controls are the safeguards that apply to a Claude API organization set up to process protected health information (PHI) under Anthropic's Business Associate Agreement (BAA). They aren't necessarily active the moment the agreement is accepted in the Claude Console: they can take up to an hour to apply. Waiting for them is the last of the three self-serve steps, after opening the organization's HIPAA settings and executing the BAA.